Five minutes of automated research matched three hours of manual effort in an AI slides feature that Anthropic described in its November 2025 article "Building AI agents for startups." The company offering it had over five million users and had hit $36M ARR (annual recurring revenue) within 45 days of the launch of Super Agent. Its multi-agent system for task automation put eight specialized AI models under Claude as master coordinator. That company was Genspark.